A sales rep complains that a demo he built with Claude is suddenly unreachable for half his team. Hannah, the sales operations admin, needs to know whether someone altered who it is shared with.

She should query the Compliance API activity feed for `claude_artifact_sharing_updated`, the activity that records an update to an artifact's sharing settings:

```
GET /v1/compliance/activities?activity_types[]=claude_artifact_sharing_updated
```

Each result includes `claude_artifact_id`, which she matches to the demo, and `claude_artifact_version_id`, the artifact version's identifier. The `audience` array holds the artifact's own sharing audience after the change, so it shows the resulting state rather than the earlier one. The `actor` field shows who acted. Because `audience` describes only the artifact's own sharing, access that comes through a folder is not reflected in it.